**What is Smarter Drafter? I keep seeing the name in the Claude marketplace.**

Smarter Drafter is a plugin listed in the Claude marketplace for legal document drafting. Its listing describes its purpose in one line: "Draft client-ready legal documents from your firm's approved templates, inside Claude." A lawyer stays in a Claude conversation, and the document is built from templates the firm has already approved. The plugin takes the form of the Smarter Drafter MCP, a connection between Claude and the firm's document automation engine, and it draws on the automations in the user's Smarter Drafter account.